`data-cobrowse-mask="true"` is the HTML attribute that masks an individual element in the Zoom Cobrowse SDK, where masking means hiding sensitive information from agents. A developer adds it directly to the element's markup. The features reference in the partner-built Zoom plugin for Claude shows it on three elements: a text input for an SSN, a password input and a `div`.

```html
<!-- Add data attribute to sensitive fields -->
<input type="text" data-cobrowse-mask="true" placeholder="SSN" />
<input type="password" data-cobrowse-mask="true" />
<div data-cobrowse-mask="true">Sensitive content</div>
```